Two actions wait at the end of a zero data retention (ZDR) rollout on Amazon Bedrock: routing eligible end customers' Claude requests to the ZDR AWS account, and telling those customers that ZDR applies. Opting the account in and changing its retention mode don't clear you for either one. Both follow the same event, which is a confirmation from the Anthropic account team that ZDR is on for that account. Ask for it in the setup step named "Confirm access and send traffic".